Property managers use a tenant-messaging assistant sold by a small software firm, and the firm's own analysts use Claude in a separate organization for their daily work. Both run on Claude Models on Google Cloud (Anthropic managed). The lead developer assumes a single trip through one web portal will cover both.

Enterprise Frontier Safeguards (EFS) has two routes here, and on Claude Platform on AWS as well. The deciding question is whose work EFS covers.

* **Customers' traffic:** An admin clicks **Open Verification Portal** on the Claude Console's Grants or Programs page and accepts the terms. The account team then supplies the remaining steps.
* **The company's own team, in an internal organization:** Contact the Anthropic account team instead of using the portal.

The tenant-messaging product starts in the Verification Portal, and the analysts' organization starts with a message to the account team.